# Worked example: a Windows-only local server in Claude Desktop on 3P

A company runs Windows, macOS and Linux devices, but its inventory MCP server exists only as a Windows executable. The administrator adds this entry to `managedMcpServers`:

```json
{
  "name": "inventory",
  "transport": "stdio",
  "args": ["--site", "north"],
  "env": { "LOG_LEVEL": "warn" },
  "platformOverrides": {
    "win32": { "command": "C:\\Tools\\inventory-mcp.exe" }
  }
}
```

**Is it valid without a top-level `command`?** Yes. A `stdio` entry normally needs `command`, the absolute path to the executable on the user's machine, but the requirement lifts when `platformOverrides` names a `command` for at least one operating system.

**On Windows.** The `win32` block replaces the entry's settings there. It says nothing about `args` (one argument per array item) or `env` (environment variables by name and value), so both keep the entry's values. The sibling keys `darwin` and `linux` would do the same for macOS and Linux.

**On macOS and Linux.** With no `command`, the server does not run, and any `toolPolicy` on the entry does not apply. The entry still counts as a managed server on those systems. As a result, Claude Code drops MCP servers that users add, and the name `inventory` is unavailable to other entries.

**On older installs.** Older versions ignore `platformOverrides`, and they and some later versions drop a local entry lacking its own `command`. Until every device is updated, the Windows values belong in the entry itself.

**Approval.** Delivered through an MDM profile, the local configuration file or the Enterprise Admin Console, the entry needs none. From a bootstrap server, `command`, `args`, `env` and `envHelper` wait for the user's approval, except when machine-scoped device management set that server's address; `trustBootstrapDelivery` overrides the default.